`anthropic-workspace-id` is a response header on the Claude API, returned next to `request-id` and `anthropic-organization-id`. It holds the ID of the workspace that the request's API key or access token resolved to. Workspace IDs begin with `wrkspc_`, and the header carries one even when the request ran in the organization's default workspace. A successful response looks like this:

```http
HTTP/1.1 200 OK
request-id: req_018EeWyXxfu5pfWkrYcMdjWG
anthropic-organization-id: 0d0e7a3b-52f1-4c7e-9a51-3f6f2f7c1b9e
anthropic-workspace-id: wrkspc_01JwQvzr7rXLA5AGx3HKfFUJ
```